An organization webhook endpoint (Claude API, beta) that predates your customer-managed encryption key taking effect does not switch keys by itself. Its `name`, `description`, and signing secret each remain under Anthropic's key until a request encrypts that value with yours. The endpoint has no field that reports which key protects a given value. Moving everything takes two actions: send an update to the endpoint, and replace its signing secret.